In a stage-lighting control assistant on Claude Fable 5.1, tools come out of an unordered collection, so their sequence shifts between requests. One rarely needed fog-machine tool is marked `defer_loading: true`. The developer is drafting a sorting layer to protect Claude's earlier reasoning and wonders whether the deferred tool is a risk too.

Preserved thinking on the Claude API uses a prefix check: a replayed `thinking` block holds only if what came before it is unchanged. Neither situation breaks it. Listing the same tools in a new order is fine, so the check needs no sorting layer. A `defer_loading: true` tool sits outside the comparison.

That second exemption is temporary, lasting only until something references the tool. From then on the fog-machine tool is inside the comparison, where tools are matched by name, description and `input_schema`.